`https_proxy` and `http_proxy`, the lowercase spellings of the proxy variables, work in Claude Code along with `HTTPS_PROXY` and `HTTP_PROXY`. When more than one is defined, Claude Code uses the first that is set in this order:

1. `https_proxy`
2. `HTTPS_PROXY`
3. `http_proxy`
4. `HTTP_PROXY`

Both HTTPS variables therefore rank above both HTTP variables, and within each pair the lowercase name comes first.